A busy associate shared only three example documents while setting up his litigation assistant, and now a warning sits at the top of his profile. He wants to know whether the tool still works.

It does. The cold-start-interview skill of the litigation-legal plugin (GitHub repository anthropics/claude-for-legal) asks for seed documents, exemplars such as a prior brief or a hold notice. When fewer than 10 are shared across the interview, Claude adds a `> LIMITED DATA` note at the top of the practice profile, under the written-on date:

```
This practice profile was written from [N] seed documents and interview answers. Downstream skills will operate but outputs will be thinner until more exemplars are added. Re-run `/cold-start-interview --redo` after collecting more templates to sharpen calibration.
```

In his case [N] is 3. Gathering more templates and re-running with `--redo` is the suggested fix.